Scanning code and reviewing suggested patches mark the two ends of the practical first steps that Anthropic planned to teach for managing vulnerabilities with Claude. The setting was to be a webinar on Nov 5, 2026, "The State of Cybersecurity: What Frontier AI Changes for Security Leaders." Attendees were told they would see how security teams carry out this scanning and patch review on their codebases, and the product named for that work was Claude Security.